**How much mouse should Claude Code handle? A comparison for fullscreen rendering**

Fullscreen rendering in the Claude Code CLI (a research preview) captures the mouse. There are four ways to work with that.

**1. Let Claude Code copy.** Click and drag, and Claude Code writes the selection to your clipboard: with `pbcopy` on macOS, PowerShell `Set-Clipboard` on Windows and WSL, and `wl-copy` (Wayland) or `xclip`/`xsel` (X11) on Linux, where PRIMARY is also filled for middle-click paste. It adds the tmux paste buffer inside tmux and falls back to OSC 52 over SSH. A toast reports the path.

**2. Select natively once.** Hold a key while dragging, and the terminal handles the selection:

| Terminal | Key |
| :- | :- |
| Terminal.app | `Fn` |
| iTerm2 | `Option` |
| VS Code, Cursor, Devin Desktop | `Shift`, or `Option` on macOS with `terminal.integrated.macOptionClickForcesSelection` enabled |
| Most others | `Shift` |

The on-screen hint shows the right key. Over SSH or in tmux, detection can fail, and the hint lists candidates.

**3. Select natively always.**

```bash
CLAUDE_CODE_NO_FLICKER=1 CLAUDE_CODE_DISABLE_MOUSE=1 claude
```

Flicker-free rendering, flat memory, and `PgUp`, `PgDn`, `Ctrl+Home` and `Ctrl+End` remain. Click-to-position-cursor, click-to-expand, URL clicking and wheel scrolling are lost.

**4. Keep only the wheel.** `CLAUDE_CODE_DISABLE_MOUSE_CLICKS=1` turns off click, drag and hover handling while the wheel and touchpad still scroll. The mouse stays captured, so native selection still needs the key from option 2. Right-click and middle-click paste keep working on terminals that support them.

With both variables set, `CLAUDE_CODE_DISABLE_MOUSE` takes precedence.